During a coding bootcamp lesson on speeding up a trivia bot, a student asked whether making Claude skip its reasoning step changes how the request's data is handled. The instructor wanted an exact answer for the course notes.

The feature in the lesson is turning off thinking on the Messages API. A request to `/v1/messages` includes `thinking`, with `thinking.type` set to the value the model accepts: `"disabled"` for Claude Haiku 5.5 or `"between_tools"` for Claude Sonnet 5.5, each at `high` effort or lower.

This feature is eligible for zero data retention. The eligibility covers `/v1/messages` with `thinking`, and it carries one qualification that belongs in the notes: restrictions apply to Covered Models. Saying only "eligible" would be incomplete, so the instructor's entry should state both the status and that exception.